**Is EFS ZDR generally available yet, and is it just the new name for the old ZDR?**

No on both counts. Enterprise Frontier Safeguards (EFS ZDR) is in beta, and it is a separate data handling arrangement for the Claude API, offered alongside legacy zero data retention (Legacy ZDR) and HIPAA readiness.

The shared letters make Anthropic's documentation easy to misread. During the EFS ZDR rollout, the bare term "ZDR" means Legacy ZDR everywhere in the documentation except the Enterprise Frontier Safeguards guide. If a page outside that guide describes a ZDR rule, treat it as a statement about Legacy ZDR and don't assume that it describes EFS ZDR.